"Step one: disconnect the old bucket. Step two: connect the new one." That draft plan, from a weather app team moving its Claude workspace's safety data to a different Amazon S3 bucket, has a gap in the middle.

For customer-owned storage in the Enterprise Frontier Safeguards (EFS) beta, detaching the old bucket first can send new Sealed Safety Data to Anthropic-managed storage. The Admin API order avoids a detach at the start. Register the new bucket and activate it. Then send the attach request, `POST /v1/organizations/workspaces/{workspace_id}`, with `inference_data_privacy.safeguards_storage` set to type `external` and `external_storage_id` holding the new bucket's ID.

The team also looks at `transcripts_storage`, the field that sends Transcripts and Safety Cases to a bucket. If it names the old bucket, they set it to the new bucket's ID in that same request.